The contractor who submitted a bike-repair diagnosis app has moved on to another client, and the owner has heard nothing about the decision. The app uses Linked billing, the beta Claude Platform OAuth feature that lets customers link organizations and pay for requests billed to them.

Anthropic usually emails the result to the person who published the app, which here was the contractor. For a later change to a live app, the email usually goes to whoever saved the change. The owner can look in the Claude Console instead, because the app's page displays the result when the review ends.

If the app was approved, it is live: the OAuth apps page lists it as **Active**, and **Who can link** reads **Any Claude user**. If the result is **Not approved**, the owner can't publish the app again on his own.